When an application's Claude API credits drain faster than expected, two questions are worth asking. First, is every task sent to a model that suits it? Picking a fitting model per task reduces credit use, and the model chosen is one of the main factors in monthly cost. Second, does identical context, such as a long set of instructions, get sent with many requests? The tool for reducing credit use on that repeated context is prompt caching.